**Five adjustments to transaction multiples in the initiating-coverage skill**

The initiating-coverage skill's valuation-methodologies reference, in the equity-research plugin of Anthropic's anthropics/financial-services repository, names five factors to consider when adjusting precedent transaction multiples, the multiples paid in past M&A deals. Market conditions cover bull versus bear markets and M&A activity levels. Deal structure distinguishes a strategic buyer from a financial buyer. Synergies matter because transactions with high synergies command premiums. Competitive dynamics concern whether there was a single bidder or multiple bidders. Time value reflects that older transactions are less relevant.